**Q: I'm picking between the Messages API, the Agent SDK and Claude Managed Agents. Do I have to hand-roll subagents in all three?**

Only the Messages API approach has you build them yourself. A subagent takes one piece of a task, works from the context it is given, and returns its answer to the main agent. The Agent SDK and Claude Managed Agents each have their own subagent support, so if you build on either, use what it provides. With the Messages API, a subagent is a separate request with its own `messages` array: your code supplies the context, sends the request and hands the answer back to the main agent. Independent pieces sent together this way run in parallel, and the task waits for the slowest.